# Troubleshooting Claude Managed Agents: stray agents, a blocked `ant apply`, unexpected versions

These entries cover Claude Managed Agents (beta). An agent is the persisted, versioned configuration at `/v1/agents`, and a session is a run created with `POST /v1/sessions` that references it.

## Agents pile up and every run has extra latency

**Cause:** the code calls `agents.create()` on each invocation. That pattern accumulates orphaned agents and adds creation latency that buys nothing.

**Fix:** move agent creation out of the runtime path. One option is to describe the agent in a version-controlled file and sync it with the CLI command `ant apply`, which writes the agent's ID to `claude-lock.json`. Each run then loads that ID and calls `sessions.create()`.

## `ant apply` refuses to run

**Cause to check:** the agent was updated outside its files, for example by a direct `POST /v1/agents/{id}`. After such an update, the next `ant apply` refuses to run.

**Prevention:** make every change to an agent managed with `ant apply` by editing its file and re-running the command.

## A new session behaves differently from an earlier one

**Cause to check:** the session was created with the string shorthand, and the agent changed in between. The shorthand selects whichever version is latest:

```
agent: "agent_abc123"
```

**Fix:** if the session must use a specific version, pass the object form of the `agent` field, which states the version explicitly:

```
agent: {type: "agent", id, version}
```

Here `id` and `version` are the stored ID of the agent and the version that the session should run.